The ap-processor skill in Anthropic's small-business plugin gives Claude example wordings for vendor-bill exceptions. In the duplicate example, Ferguson invoice 88231 appears twice, emailed 3/2 as a PDF and again on the March statement, with the same invoice number, so one is a copy. In the received-but-never-billed example, Ferguson receiving ticket 2201 has no matching bill, which is "Worth knowing before the month closes." In the unreadable-field example, glare hides the total on a photo of a Watsco invoice, and the total is needed before the bill can be staged.